**`permissions.allow` rules in the action's `settings` input**

A `permissions.allow` rule pre-approves built-in tools through Claude Code settings. In the Claude Code GitHub Action, you add the rule to the `settings` input of the `anthropics/claude-code-action` step. That optional input holds Claude Code settings either as a JSON string or as a path to a settings JSON file. The CLI route to pre-approving tools is separate: it uses the `--allowedTools` argument in `claude_args`.